**Combining threads with pause and resume**

To let turns on a Claude API message thread pause and then continue, each request of that thread has to carry two beta headers. Your code should also handle a response that comes without a resumption token, which can happen on a thread. The header for the Resumable Messages beta is `resumption-2026-10-08`, and the one sent beside it for message threads is `message-threads-2026-08-12`.